**`scope` is absent from MCP Python SDK challenges**

The `scope` parameter does not appear in the authorization challenges sent by the Model Context Protocol (MCP) Python SDK. Following a `401`, clients get the scope names from `scopes_supported`, a field of the server's Protected Resource Metadata document. The `403` case, sent when a token lacks a required scope, is less dependable: some clients request only the scopes they already have. Step-up authorization, in which a client authorizes again to gain the missing scope, might therefore not obtain it.